Retry logic that obtains one JWT up front and then resends it on each attempt is the most common way to reuse an identity token. Workload Identity Federation, which turns identity provider JWTs into short-lived Claude API tokens, treats any token with a `jti` claim as single-use by default. Workloads that call their identity provider directly should therefore mint a fresh JWT per exchange and keep none cached for later exchanges. Otherwise the repeated exchange fails with `jti_reused`.